A communications officer at a museum has years of material saved in different programs: an exhibition brochure laid out in InDesign, a banner built in Photoshop, a donor presentation in PowerPoint and several leaflets that survive only as PDF files. He would like an AI agent to work from these files, and he does not want them reduced to pictures along the way.

The CoDesign plugin in the Claude marketplace covers all four file types. According to its listing, a user can bring in existing work, and "InDesign, Photoshop, PowerPoint and PDF files stay editable." CoDesign is described there as a design engine for AI agents such as Claude Code, Codex and PI, made for editable designs. On the listing's account, the officer can begin with the brochure, banner, slides and leaflets that he already has.